**If Claude Code rewrites several parts of our request builder to protect `thinking` blocks, how will a reviewer tell which change helped?**

The last two steps of `/claude-api preserved-thinking-migration`, in the `claude-api` skill, supply that evidence. In Fix, each place where your code edits the history before a `thinking` block is replaced with the matching pattern from the guide "Change tools or instructions without failing the prefix check". The skill measures again after each replacement, not once at the end. In Report, it summarizes every cause, the change made for that cause, and the counts before and after. Measuring means replaying sessions through the Messages API, so those replays are billed at the model's normal rates and need your approval.